**Applying from a terminal at a music-licensing company**

The tooling lead for a music-licensing metadata service does all AWS work from a shell and asks what it takes to apply there, so that label clients' Claude requests can go unstored.

Requesting zero data retention (ZDR) access for end customers on Amazon Bedrock needs AWS CLI 2.42.0 or later. It also needs a role that can run the commands, holds `sts:GetWebIdentityToken` and `sts:TagGetWebIdentityToken`, and has at least an hour left in its session. Two commands follow:

```bash
aws iam enable-outbound-web-identity-federation

aws bedrock start-trusted-access-program-account-application \
  --program-identifier anthropic-zdr-platform \
  --region us-east-1
```

The first switches on outbound identity federation, the mechanism by which AWS confirms to Anthropic that the account belongs to you. A `FeatureEnabled` error there just means it was on already. The second submits the application and returns an `applicationToken` for the admin's portal link.